**Q: Which private equity firms is Anthropic's Claude partnership for, and where do we reach out?**

Anthropic's PE Partner program (PE is short for private equity) is aimed at firms that fit two descriptions. The firm is "actively investing in AI-powered value creation," and it wants to empower its portfolio companies, the businesses it has invested in, with Claude. Anthropic says it would "love to hear from" firms that match, and it invites them to get in touch through the program's contact-sales page at claude.com/contact-sales/pe-partner. Through the program, Anthropic partners with private equity firms to drive Claude adoption and success across their portfolios.